**I've done Zoom's authorization code exchange before. With PKCE, is it the same request with one extra parameter?**

Yes, the addition is `code_verifier`. PKCE (Proof Key for Code Exchange) has the client generate a random verifier before authorization and present it when trading the authorization code for a token. The zoom-oauth skill in the partner-built Zoom plugin (anthropics/knowledge-work-plugins) gives the request as:

```bash
POST https://zoom.us/oauth/token?grant_type=authorization_code&code={CODE}&redirect_uri={REDIRECT_URI}&code_verifier={VERIFIER}

Headers:
Authorization: Basic {Base64(ClientID:ClientSecret)}
```

The `grant_type`, `code` and `redirect_uri` parameters match the ordinary exchange, and the skill's PKCE example keeps the same Basic header built from the Client ID and Client Secret.